**Q: Scopes for session reservations in Zoom Events?**

There are three, one for each reservation endpoint. The granular OAuth scopes reference in the partner-built Zoom plugin, found in Anthropic's knowledge-work-plugins repository, gives `zoom_events:read:list_session_reservations` for listing session reservations, `zoom_events:write:session_reservations` for adding them, and `zoom_events:delete:session_reservations` for deleting them. Only the listing scope has `list_` in its name. Each scope is also available with an `:admin` suffix, so the add endpoint is listed with this pair:

```
zoom_events:write:session_reservations
zoom_events:write:session_reservations:admin
```